**What number does Anthropic's cost optimization cookbook track to show that a change helped? Total tokens?**

Cost per task. The cookbook, "Cost optimization on the Claude API", starts from a working agent, applies cost levers to it, and shows the cost per task after each step. You can therefore read what a unit of the agent's work costs before and after every change.

That measure lines up with Anthropic's advice for choosing or switching Claude models, which is to compare on cost per completed task and not per token. The notebook is at platform.claude.com/cookbook/cost-optimization-cost-optimization.